Prospect intake, a skill in the Claude for Financial Advisors plugin released by Anthropic, works on the information that a prospective client shares. It organizes that material into three items: a summary, an analyst handoff and a what-to-expect memo. The purpose is for the first meeting to start with the basics already in place.